**A colleague says she never got her invite to our organization. I'd like to look it up through the Claude API, but I'm not sure whether whoever sent it typed her address with capital letters. Will that break the search?**

Capitalization won't matter. The List Invites endpoint (`GET /v1/organizations/invites`) has an optional `email` query parameter that filters by the address the invite was sent to, and the match is normalized and case-insensitive. It works the same way as the `email` filter on the Users list.

```bash
curl "https://api.anthropic.com/v1/organizations/invites?email=user@example.com" \
    -H 'anthropic-version: 2026-10-21' \
    -H "Authorization: Bearer $ANTHROPIC_API_KEY"
```

An invite sent to `User@Example.com` is found by that request. The value you pass has to be in email format.